The eval-audit-and-sweep skill from Anthropic's "Picking the Right Model" workshop sets several rules for what appears on its sweep plots. A model with no effort axis, which in its early-2026 grid is Haiku (`claude-haiku-4-5`), is drawn as standalone points, one per thinking state, with its own legend entries. Redundant baseline cells are dropped, for example a model's "no thinking, no effort" point when its full effort line is already plotted. Values are means across trials, and error bars stay off unless the user asks for them.